**The `updates` array of `ClaudeOrganizationSettingsUpdated`**

`ClaudeOrganizationSettingsUpdated` is one of the activity objects returned by `GET /v1/compliance/activities`, the activity feed of Anthropic's Compliance API. Its `updates` field is an array with one entry for each organization setting that changed. An entry names the setting in `type` and can carry `current_value`, the value immediately after the change, and `previous_value`, the value immediately before it. Both value fields are optional and can be null.

```json
{
  "type": "ask_your_org_enabled",
  "current_value": true,
  "previous_value": false
}
```